**New GitHub tools that ask before each call in Claude Desktop**

Four change-making tools joined the built-in GitHub connector of third-party Claude Desktop deployments on 2026-10-27, and by default each one prompts before every call. `create_repository_ruleset`, `custom_properties_write` and `assign_copilot_to_issue_with_intent` belong to toolsets that are off by default, and the fourth tool is `update_issue_comment`. They arrived because Claude Desktop v4.29.0 updated the connector to github-mcp-server v2.0.2.